**Do Claude Tag rule events show a domain entry before or after an edit?**

*I changed a domain entry on one of our Claude Tag Bundles and found the event in the Activity Feed. Are the values in it the old configuration or the new one?*

They are the new one. In the Activity Feed, `ccr_agent_proxy_rule_created` and `ccr_agent_proxy_rule_updated` both describe a domain entry as it is after the change. The names use the feed's vocabulary: a proxy profile is a Bundle, and a proxy rule is either a domain entry or the hosts and paths that get a Bundle credential. So the `hosts` and `action` values in an update event are the state that the edit produced.

The same events are recorded for edits in claude.ai and through the Claude Tag API, which is in beta for Claude Enterprise organizations only.